To see how tasks were designed when they shipped as an experimental feature in the `2025-11-25` Model Context Protocol (MCP) specification, read the proposal numbered SEP-1686 (Tasks), dated 2025-10-20. Its status is Final, and it records the design as accepted without tracking later protocol changes. One such change matters to implementers: in the draft specification, tasks no longer belong to the core protocol. They live in an extension named `io.modelcontextprotocol/tasks`, covered by SEP-2663. Treat SEP-1686 as history and consult the current MCP specification for binding rules.